**Vault files under `vaults/` in an `ant apply` repo**

A vault file, for example `vaults/team.yaml`, defines the container of a Managed Agents vault and nothing inside it. Its contents are `display_name`, plus metadata. `ant apply`, the Anthropic CLI command that syncs repo files to the Claude API (`ant` 2.18.0 or later), creates or updates the vault from that file. A credential is never written into it.